A builder who wants a Claude plugin to reach people across Free, Pro, Max, Ultra, Team, and Enterprise plans has a different goal from one who only wants colleagues to use it. For colleagues, Team and Enterprise plans offer sharing the plugin with specific people or publishing it to the organization. For the wider audience, the route is to submit the plugin, a bundle of skills, MCP connectors, commands, and agents, to Anthropic's directory. The listing appears only after Anthropic has checked the submission.